**`theme.inputs.light` and `theme.inputs.dark` for the title bar**

`theme.inputs.light` and `theme.inputs.dark` hold the light and dark colors on the `theme` that `makeColors` returns in a Claude Code colors mod. To tint the title bar of a Code tab session opened in its own window, add these JavaScript lines to `register.js` right after the `makeColors` call:

```javascript
Object.assign(theme.inputs.light, { 'bg-title-bar': '#1d5fd1' })
Object.assign(theme.inputs.dark, { 'bg-title-bar': '#7fb0ff' })
```

The bar becomes a faint blue, because the app uses only a little of the color. Claude Desktop v19.28495.1 or later is required, or v19.56994.1 or later with a third-party provider.